# Budgeting requests against the Compliance API rate limit

Six hundred requests per minute is the ceiling that every `/v1/compliance/*` endpoint of Anthropic's Compliance API shares. The limit is counted per parent organization, the top-level container of a Claude Enterprise tenant. A standalone Claude Console organization, meaning one without a parent, sits outside any Enterprise tenant, authenticates with Admin API keys, and is counted as its own organization.

Suppose a Claude Enterprise tenant plans three jobs that run at the same time:

| Job | Requests per minute | Budgets it draws on |
| --- | --- | --- |
| Activity Feed polling | 100 | Shared limit |
| Local session transcripts | 300 | Shared limit only |
| Remote session transcripts | 250 | Shared limit plus a second budget |

The total is 650, which is 50 over the shared limit, even though no single job comes near 600. One job has to slow down or move to another time. Trimming the total is also not the whole check for the third row, since the remote session endpoints carry an extra request budget of their own.

Placing a session in the right row depends on where it ran. Local sessions happen on users' machines and are captured while the user is signed in with a Claude Enterprise account; they come from Cowork, Claude Code, Claude Science, Claude for Microsoft 365, Claude in Chrome, and the Claude add-ins for Google Docs, Google Sheets, and Google Slides. Remote sessions are Cowork sessions begun on claude.ai web or mobile, Claude Tag sessions begun in Slack, and sessions in the new projects experience wherever those run. Remote sessions execute in Anthropic-managed cloud environments, and Claude Tag can additionally use a self-hosted runner pool.